**Q: We run Anaqua today. My understanding is that once the ip-legal portfolio skill's register is filled in, it becomes our system of record. Correct?**

No. The portfolio skill in the ip-legal plugin of Anthropic's claude-for-legal repository says that if you use Anaqua, CPA Global, Clarivate, Alt Legal or another IP management system, that system's docket is authoritative for your assets. The tracker is there to organize and surface that system's data, not to replace it.

The skill also gives Claude an explicit instruction on this point: do not let the user treat the register as the system of record unless the IP management system is sync-integrated. Without that sync, the register helps you see what is coming due while Anaqua's docket remains the authority.